**Q: For the full diagnostic run in Zoom's Probe SDK, I believe there's nothing to look at until the final report shows up. True?**

Not true: live stats stream while the run is in progress. The probe-sdk skill of the Zoom plugin for Claude, which is partner-built and kept in the anthropics/knowledge-work-plugins repository, calls this step comprehensive diagnostics and starts it with one call:

```js
startToDiagnose(jsUrl, wasmUrl, config, statsListener)
```

Its four arguments are `jsUrl`, `wasmUrl`, `config` and `statsListener`. After starting it, the app streams the live stats and waits for the final report payload. Comprehensive diagnostics is the fourth of five lifecycle steps, coming after the targeted audio and video diagnostics and before tear-down and cleanup.